The login service at a textile mill separates its tenants by path, and the dye-batch MCP server belongs to `/realms/example`. Its developer wants Claude Enterprise to find the private sign-in endpoints through an MCP tunnel by reading edited discovery documents, a method called split metadata.

First, the authorization server needs its own route through the tunnel. Two documents are then edited. The authorization server's is normally `/.well-known/oauth-authorization-server`, or `/.well-known/openid-configuration` if only that is published. Because the mill's new `issuer` has a path, the one to edit is `/.well-known/oauth-authorization-server/realms/example`.

The second is the MCP server's `/.well-known/oauth-protected-resource`, whose `authorization_servers` must hold the new `issuer` exactly, path included:

```json
{
  "resource": "https://docs.abc123.tunnel.anthropic.com/mcp",
  "authorization_servers": ["https://auth.abc123.tunnel.anthropic.com/realms/example"]
}
```

Clients on the mill's own network that read these documents can't sign in afterward.